# Briefing: The ShipBob Connector for Claude

**What it is.** The ShipBob connector is listed in the Claude marketplace under the line "Your orders, inventory, and shipments from any prompt." A connector links Claude to an outside service, and this one links it to a merchant's ShipBob account.

**What Claude can reach.** Claude gets live access to four kinds of data: orders, inventory, products and shipments. That access extends across every channel and every fulfillment center on the merchant's account.

**Who provides it.** ShipBob built the connector and ShipBob maintains it. It is included for every ShipBob merchant.

**How access is authorized.** The connector uses OAuth, a standard for granting an application access to an account. ShipBob's listing says that, because of this, a merchant's data "stays secure and scoped to your account."

**What ShipBob suggests doing with it.** The listing names three example jobs:

1. Spot SKUs (stock keeping units, the codes that identify individual items) that are about to stock out.
2. Investigate orders that are in exception.
3. Pull transit breakdowns of last week's shipments.

The first job concerns inventory, the second concerns orders and the third concerns shipments, so the three examples touch three of the four data types that the connector opens to Claude.